Status 409 on an IP allowlist write tells the caller two things: the stored list is no longer the one that it read, and none of its request was saved. The Claude Admin API (beta) returns this status when two conditions both hold, namely that the version sent is out of date and that the request would alter the list. A fresh read, the same edit applied to the fresh ranges, and a new write resolve it. The field being compared is `ip_ranges_version`, which labels a stored list and is mandatory on each write, as is `ip_ranges`.